**Hobbyist question: I asked Claude Fable 5.2 to add a CSV exporter, and it mirrored my existing JSON exporter instead of sharing code. My prompt never mentioned ownership. Normal?**

That matches what Anthropic observed on small coding tasks. Claude Fable 5.2 pays close attention to whose code it is working on. When the prompt said nothing about ownership, or presented the code base as someone else's, the model tended to add to the structure already there, even if that meant duplicating code. Prompts that called the code base the model's own led it to consolidate duplicates often and sometimes to make related fixes unasked. If you want structural improvement, tell it that it owns and maintains the codebase, then review the extra changes it makes.